The file `template/SKILL.md` in Anthropic's GitHub repository anthropics/skills is a starter template for a skill, which is a folder of instructions, scripts and resources that Claude loads dynamically for specialized tasks. It has two parts. First comes YAML frontmatter, a metadata block set between `---` lines, with two fields: `name` and `description`. After that is a Markdown body that holds only a placeholder heading. The full template reads:

```markdown
---
name: template-skill
description: Replace with description of the skill and when Claude should use it.
---

# Insert instructions below
```